The `rfq-to-quote` skill in Claude for Manufacturing saves each pause so that a new session can resume it. It saves the intake form on the Open work page with `open_questions` word for word as sent, sets `paused_at_step` and `waiting_on`, and writes the inquiry's line to the page's `## Open inquiries` block. On resume, it brings in the page, reads the line, opens the form from it and continues at `paused_at_step`. It never starts the inquiry over.